**Telling the primary thread from its children**

A thread listing for a multiagent session in Claude Managed Agents (beta) contains the primary thread together with any child threads, and a Python client that wants to stream a subagent must pick out a child. Children have a value where the primary thread has null, so the first thread with a value will do. The field to inspect is `parent_thread_id`.

```python
child_thread = next(
    thread
    for thread in client.beta.sessions.threads.list(session.id)
    if thread.parent_thread_id is not None
)
```